**Fetching one memory from a polyglot codebase**

When services in several languages each need to read a memory out of a Claude Managed Agents memory store (beta), they call the same operation under different names. A PHP service writes `$client->beta->memoryStores->memories->retrieve()`, and a Java one chains `client.beta().memoryStores().memories().retrieve()`. TypeScript uses `client.beta.memoryStores.memories.retrieve()`. C# capitalizes it as `client.Beta.MemoryStores.Memories.Retrieve()`, while Go keeps that prefix and ends differently, with `client.Beta.MemoryStores.Memories.Get()`. A shell script runs `ant beta:memory-stores:memories retrieve`.